A prompt line asking for a direct answer with no deliberation failed, in Anthropic's testing, to stop one model from thinking at `medium` effort or higher, which makes a lower effort level the control to use there. That model is Claude Fable 5.2. It and Claude Mythos 5.2 think ahead of nearly all replies at `high` effort and above. Other models vary in how often they skip reasoning on an easy query under adaptive thinking, the Claude API feature that lets Claude set its own amount of reasoning.